Whether a tool call becomes an asynchronous task is the server's decision in the MCP (Model Context Protocol) Tasks Extension, as accepted in SEP-2663 (created 2026-04-27, Final; later protocol changes are not reflected). The client only declares support for the extension on its `tools/call` request. If the server's own logic opts for a task, the reply arrives right away and holds a task handle instead of the tool output: `"resultType": "task"`, a `taskId`, a `status` such as `"working"`, the timestamps `createdAt` and `lastUpdatedAt`, plus `ttlMs` and `pollIntervalMs`. This reply is called a `CreateTaskResult`.